A broken "Show Image" placeholder is what appears when a chat preview embeds Canva's autofill thumbnail after it has expired, which happens within minutes because the `design.canva.ai/...` link is an authenticated, short-lived CDN URL. An exported file avoids the problem: Anthropic's reference calls the URL from `POST /exports` permanent, and safe for chat previews, HubSpot post attachments and sharing with the business owner. Hence the rule in canva-creator, a skill in the small-business plugin: "Always export each design after generation, before showing previews."